`POST /api/v1/monitor` creates a Datadog monitor. The datadog-api skill in Anthropic's claude-tag-plugins repository gives this body:

```json
{"type":"metric alert","query":"avg(last_5m):...> 0.8","name":"...","message":"@slack-oncall","options":{"thresholds":{"critical":0.8,"warning":0.6},"notify_no_data":false,"renotify_interval":0}}
```

The same body sent to `POST /api/v1/monitor/validate` is validated without a monitor being created. An existing monitor is changed with `PUT /api/v1/monitor/{id}`, whose body is partial and contains only the fields being changed.